**Finding out what went wrong after a release**

Omar volunteers as the web developer for a community food bank. An hour after his latest release on Vercel, a coordinator messages him that the volunteer signup page shows an error. He needs to read the records from that release and make sense of them, and he already has Claude Code open.

The Vercel plugin for Claude Code has a slash command for this job:

```
/vercel-logs
```

Running `/vercel-logs` fetches and analyzes deployment logs. It covers both parts of Omar's need, since it retrieves the logs and examines them, all inside his coding environment. The plugin also offers live log streaming with the `--follow` flag for real-time debugging, which suits a problem that is still happening. Omar could ask in ordinary language as well, by saying "check my deployment logs."